**When a pre-approved `git` command in a Claude Code skill is not honored**

A skill's `allowed-tools` entry can cover an injected Bash command and still be disregarded by Claude Code. That happens for commands containing `git`, and for commands Claude Code can't parse, when the nearest repository at or above the working directory has a `HEAD` file sitting directly next to `refs` or `commondir`. Running `/permissions` in the session lets you allow the command, provided you trust that folder. A folder with this layout is one that looks bare, and the restriction is the bare repository folder limit.